**When mismatched `model.inference_geo` pins are rejected**

Mismatched `model.inference_geo` values in a Claude Managed Agents (beta) roster produce a 400 validation error. The field pins an agent's inference geography, and the coordinator and all the agents it delegates to must share one value or all leave it unset. The check applies at two moments. The first is when the coordinator agent is saved. The second is at session creation, if a `model` override changes any of the pins. A roster that passed on save can therefore still fail later.